Legacy ZDR is the only arrangement under which Claude Managed Agents (beta) qualifies for zero data retention (ZDR), and the exception applies only to self-hosted Managed Agents. Outside that combination, Managed Agents is not ZDR-eligible. A Managed Agents session is a stateful resource, so its transcript is kept until you delete it.